**Setting `high` effort explicitly on Claude Sonnet 5.6**

`high` is the effort level that Claude Sonnet 4.6, Claude Sonnet 5 and Claude Sonnet 5.5 applied when a request named none. On Claude Sonnet 5.6 it has to be requested, because a request without an effort level runs at `medium`. A migrating application has two options: set `high` in its Messages API requests to remain at the earlier level, or test several effort levels before choosing one.